# How to write rules.json with the tres-erp-rule-suggestions skill

In the TRES Finance plugin's `tres-erp-rule-suggestions` skill, approved ERP rules are written to `rules.json`, a JSON array, before they are applied to Tres Finance.

**1. Name each rule.** Names must be unique per integration. Check `existing_rules.txt` and follow the organization's convention if it has one. Common patterns go by wallet number (`"21"`), by purpose (`"Swap Clearing"`) or by asset (`"ETH Inventory"`). Without a convention, use descriptive names.

**2. Write conditions from real data.** Include only condition keys that have values. Spell `asset_class` names exactly as in the verified list in `transaction_profile.txt`, take wallet identifiers from `wallets.txt`, and take tags from the tags section. Create no tag-based rules if no tags exist.

**3. Assign accounts.** Seven fields are available: `inventory_account`, `income_account`, `expense_account`, `fee_account`, `gain_account`, `loss_account` and `unrealized_gain_loss_account`. Each value is the UUID in parentheses after the account name in `chart_of_accounts.txt`.

**4. Set the flags.** `"is_default": true` marks the default rule, which the `upsertRule` mutation creates as `type: "DEFAULT"`. `is_ignore: true` marks an ignore rule, and transactions that match it are excluded from the journal.

```json
[
  {
    "name": "ENA Inventory",
    "conditions": {
      "asset_class": [{"name": "Ethena", "verification_status": "verified"}]
    },
    "accounts": {
      "inventory_account": "019cb750-28f8-72b7-8af0-8c9fba1d7555"
    },
    "is_ignore": false
  },
  {
    "name": "Spam",
    "conditions": {
      "tags": ["SPAM"]
    },
    "accounts": {},
    "is_ignore": true
  }
]
```

The first rule sends the verified Ethena asset class to its own inventory account. The second assigns no accounts and keeps SPAM-tagged transactions out of the journal.